A day's worth of research finished in minutes is how Anthropic's October 28, 2026 article characterizes the production of a competitor brief in Claude. The brief in this illustration covers four things about the competitor, namely recent acquisitions, product capabilities, market share and positioning, with citations to the research of IDC Research (IDC). The scenario is one of the article's examples of using IDC Quanta, IDC's technology intelligence platform, in Claude.